**Allowed tools of `/telegram:configure`**

The `/telegram:configure` skill, which sets up the Telegram plugin from Anthropic's claude-plugins-official repository, declares its tools in the `allowed-tools` field of its SKILL.md frontmatter. It lists Read and Write, and it lists Bash in four command patterns only, for `ls`, `mkdir`, `echo` and `chmod`:

```yaml
allowed-tools:
  - Read
  - Write
  - Bash(ls *)
  - Bash(mkdir *)
  - Bash(echo *)
  - Bash(chmod *)
```